"Which sponsors haven't been invoiced yet," "Export the VIP segment as a CSV," and "Add a dietary-restrictions question to the registration form" are sample prompts that Blackthorn offers for Claude. Others on its list are "Clone last year's user conference into a new event for October," "Schedule the reminder email for everyone who hasn't checked in yet," and a request for a conference's registration funnel with its drop-off points. Blackthorn presents them as typical asks for Blackthorn Forge MCP, its MCP server for events in Salesforce.